# A conversation between engineers about another install and a new server

*Priya maintains a Claude Enterprise MCP tunnel, which makes her company's MCP servers available in claude.ai. Tomás has just deployed another install of that tunnel on a new Kubernetes cluster, and the team is adding a server with the route `metrics` at the same time.*

**Tomás:** The rollout finished. Should I request connectors for all our servers again?

**Priya:** Only for `metrics`. On another install of an existing tunnel, any server that already has a connector is skipped.

**Tomás:** What does the Owner click for that one?

**Priya:** In claude.ai, **Organization settings > Connectors**, then **Add** or **Add connector**, then the custom connector option. If a type is requested, it's **Web**. They fill in the URL, name and authentication settings, keep **Tunnel OAuth configuration** off, and click **Add**. That works here because our authorization server is neither inside the network nor blocking Anthropic by source IP. In some of those cases, different steps take over.

**Tomás:** And which log do I watch?

**Priya:** Select the gateway pods with `-l app.kubernetes.io/component=gateway`. Two containers matter. `tunnel-client` tells you whether Anthropic accepted the connect token, and `mcp-proxy` lists completed requests to our MCP servers.

**Tomás:** A member just ran a tool successfully in Claude, so I'll close the ticket.

**Priya:** Did your install log it? The requirement is a `request completed` line with status `200` or `202` in the `mcp-proxy` log of the new install itself.

**Tomás:** Nothing there. The line is on the original cluster.

**Priya:** Then ask the member to call the tool again, check within 2 minutes each time, and continue until your install shows the line.